**Q: `/legal-clinic:deadlines` says it has no plausibility checks for my state. How do I add them?**

A: Build a band file, the table of typical deadline ranges that the `deadlines` skill in Anthropic's claude-for-legal legal-clinic plugin uses to sanity-check students' dates. As supervisor, copy `references/plausibility-bands/IL.md` as a template. Working from your state's rules, fill in one row for each deadline type your clinic sees most, giving the typical range, the triggering-event handling, the computation-of-time rule and a short cite. Save the result as `references/plausibility-bands/{state}.md`, where `{state}` is your jurisdiction's two-letter code, and re-run `/legal-clinic:deadlines`. Until you do, each deadline the skill accepts carries `warnings: no-plausibility-band`, and your review should treat the dates as unchecked.